**My chat code inserts a system message halfway through the conversation. Does it stay there when I call Claude with the OpenAI SDK?**

No, it moves. The OpenAI API accepts `system` and `developer` messages at any point in a chat, but Anthropic's OpenAI SDK compatibility layer for the Claude API hoists them, meaning it lifts them out of their positions. It joins them all with one newline character (`\n`) between each, and sends the combined string as the top-level `system` field, in front of every message.

For both roles, `content` is fully supported apart from that relocation, while `name` is ignored. If an instruction must arrive partway through, use mid-conversation system messages in the native Claude API.